Release day was close, and a QA lead named Hana had a batch of code changes to sign off, a web app and an API to test, and only a rough idea of how the services connected. Her team had installed AWS Agents for DevSecOps in Claude Code, and she asked which of its two agents did this kind of work.

The answer is AWS Ops Agent. Within the plugin, it handles release readiness review of code changes, automated release testing of web and API based applications, operational incident response, and topology exploration, which means looking at how the parts of a system are laid out and connected.

The other agent, AWS Security Agent, covers code security scanning, penetration testing and vulnerability remediation. Hana reaches either one through natural-language prompts once AWS credentials are configured.